**Finding the right Claude Code managed setting for an administrative goal**

An administrator locking down Claude Code can map each goal to a key in managed settings, the organization-level configuration that the client enforces. Restricting how developers log in and which organization they use calls for `forceLoginMethod` and `forceLoginOrgUUID`. Defining environment variables or routing to an API provider is done through `env`. Requiring sandbox isolation means setting `sandbox.enabled`. Keeping a particular tool, command, or file path off limits is the role of `permissions.deny`. These concerns go in settings rather than in a managed CLAUDE.md, which only guides behavior.